**Side by side: the two-marker and four-marker layouts for Claude prompt caching**

Explicit prompt caching in the Claude Messages API works by attaching `"cache_control": {"type": "ephemeral"}` to a content block. Each marked block is a cache breakpoint, and a request has four available. Two layouts cover a plain chat and a tool-using assistant that answers from retrieved documents (RAG).

| | Plain multi-turn chat | Assistant with tools and documents |
|---|---|---|
| Markers used | Two | Four, the full allowance |
| Markers that stay put | System message | Last tool definition, static system instructions, knowledge base documents |
| Marker that moves | Final block of the final message | Final user message |

*The two-marker layout.* One marker advances every turn, while the other remains on the system message. The stationary one is a safeguard: when the system message has gone unused for more than 5 minutes and been evicted, the next request writes it back. This layout keeps an ongoing conversation's context without processing the same information again and again. Per request, the newest assistant and user turns are written (`cache_creation_input_tokens`), the conversation up to the previous turn is read (`cache_read_input_tokens`), and `input_tokens` is minimal.

*The four-marker layout.* Breakpoint 1 closes the tools cache, breakpoint 2 closes the reusable instructions cache, breakpoint 3 closes the RAG context cache, and breakpoint 4 closes the conversation history cache. No marker is left over for a fifth segment. Since `input_tokens` counts what follows the final breakpoint, and that breakpoint is on the final user message, the field sits near 0 on the first request and on later ones.

A customer chat with one long system prompt matches the first layout. An agent whose tools, instructions and documents change independently of each other matches the second.